Display columns picked in build-eval, the stage where an eval for a Claude-powered app is constructed, do not have the last word on which performance data a later hill-climb tracks. The hill-climb (repeatedly running the eval and changing the app) keeps a state file, `_state.json`, with a `perf_fields` entry. A goal of cutting cost requires `cost_usd` in `perf_fields`, and a goal of cutting latency requires `latency_s`. The requirement stands even if that field was never selected for display.